A maintenance programmer at a manufacturer keeps an old inventory application in Subversion. He wants an assessment that includes the raw values of any passwords found, and his working folder has no git repository.

The code-modernization plugin's `modernize-assess` command normally keeps its credential inventory, `SECRETS.local.md`, out of commits through `analysis/.gitignore`. A `.gitignore` protects nothing under another version control system, so the command tells Claude to check for `.svn`, `.hg` and `CVS` too.

With no git repo, the instruction has two parts. Claude refuses `--show-secrets`, the flag that would add raw credential values to the inventory. It also writes `SECRETS.local.md` to `~/.modernize/$system/`, where `$system` is the system's name, and tells the user where the file went and why. The programmer therefore gets an inventory with masked previews in that directory and no raw-value column.